# Worked example: turning a request list into Claude Desktop on 3P keys

An IT lead hands over four requests for a Claude Desktop on 3P deployment (the app in third-party mode) and asks whether the Admin Console can handle them. Each request maps to managed-configuration keys.

**"Cap token use and warn people."** In the Limits category, `inferenceMaxTokensPerWindow` is the maximum tokens per window, `inferenceTokenWindowHours` is the token cap window, and `inferenceTokenWarningPercent` is the token limit warning.

**"Set how long sessions are kept."** Limits has a retention period per session type: `chatSessionRetentionDays`, `taskSessionRetentionDays` and `codeSessionRetentionDays`. Before version 19.28495.0 the task key was `coworkSessionRetentionDays`. `codeSessionRetentionIncludeSshAndWsl` is the setting "Delete idle SSH and WSL Code sessions".

**"Control updates."** The Telemetry & updates category supplies these:

| Key | Name in the app |
| - | - |
| `disableAutoUpdates` | Block auto-updates |
| `autoUpdaterEnforcementHours` | Auto-update enforcement window |
| `autoUpdaterIdleRestartHours` | Auto-update hold while Claude is in front |
| `installedUpdateEnforcementEnabled` | Restart to apply installed updates |
| `installedUpdateEnforcementHours` | Installed-update enforcement window |
| `updateViaUpdatesHost` | Check for updates on releases.claude.com |
| `releaseChannel` | Release channel |

**"Tune telemetry and configuration refresh."** That category also holds `otlpContentCapture` for content capture, `otlpTracesEnabled` for exporting traces, `otlpAttrMaxChars` for the telemetry attribute length limit, and `rateChatsEnabled` for rating chats. For configuration, it offers `configRecheckIntervalMinutes` (re-check interval), `relaunchEnforcementHours` (relaunch window) and `disableLocalConfigCache`, which keeps only the organization ID and restrictions on disk.

The answer for the IT lead is yes, because every key named here works with the Admin Console.